Three related agreements sit on an analyst's desk, and he has been summarizing them piece by piece, pasting the notes into one file and merging them by hand. He wants a program to do the same thing.

His manual routine matches a technique that the Claude Cookbook's summarization guide calls meta-summarization, built on the Claude API in Python. It has three steps. First, the documents are broken into smaller, manageable pieces called chunks. Second, each chunk is processed separately, which produces one summary per chunk. Third, those chunk summaries are combined into a meta-summary of the entire document.

In the guide's example, the three documents are joined into one text before chunking. The interim summaries use `claude-haiku-5-5`, and a final request to `claude-sonnet-5-5` receives all of them with an instruction to combine them into a coherent overall summary.